# Questions and answers: running `load_test_mode` on a Claude apps gateway

`load_test_mode` is a `gateway.yaml` block that makes a Claude apps gateway return canned replies and call no model provider. It must never be enabled on a gateway that developers use.

**I added the block and the gateway won't start. Why?**
There are three known causes. The server may run a Claude Code version earlier than v2.1.282, which rejects the key. The block may lack its required `enabled` field. Or the mode is on and the database already holds spend by some developer, in which case the test deployment needs an empty database of its own.

**In what order do I upgrade or roll back?**
Bring all replicas to v2.1.282 or later, then add the block. Going backward, delete the block first and downgrade afterward.

**Can I switch the mode off and keep my numbers?**
Yes, by setting `enabled: false`:

```yaml
load_test_mode:
  enabled: false
  reply_tokens: 2000
  reply_seconds: 0
```

**What do the numbers accept?**
`reply_tokens` takes a whole number between 1 and 100000 (default `750`) and roughly sizes each reply. `reply_seconds` takes 0 to 600 (default `9.5`). Zero sends the reply in one piece, which is also how non-streaming requests are always answered.

**What does a passing test prove?**
It exercises the gateway, your Postgres, and whatever sits in front of the gateway. Provider limits, speed, and network path are outside it, as is the wait at each replica's limit on concurrent upstream requests. Watch for the `client requests are open` warning, which still appears past that limit and shows where production traffic would start waiting.

**Can I size replicas from the CPU reading?**
Treat it as a low estimate, much lower before v2.1.283: no model request is sent, and production also encrypts traffic to the provider. Verify the count with a small real-provider pilot.